Who owes money, and how late they are, is answered for QuickBooks users from the invoice list. The business-pulse skill in Anthropic's Small Business plugin filters it to unpaid invoices, ages them in buckets of 0–30, 31–60 and 61+ days since due, and names customer, amount and days overdue for anything over 30 days late. Two dedicated tools cover the rest. Comparing this month's revenue with last month's uses `profit_loss_quickbooks_account`, and the current bank balance, plus any available change from the prior week, uses `cash_flow_quickbooks_account`.